Sensitive access belongs in private Slack channels only, because a channel's members can use whatever Bundles (Claude Tag's named sets of access) it has by way of Claude. After choosing the channel, look up its `slch_` ID rather than the ID that Slack assigns. Then pass it, with the Bundle's `capp_` ID, to `bundles.targets.create` in the Python SDK. The call is part of the beta Claude Tag API for Claude Enterprise organizations only.

```python
client = anthropic.Anthropic()

channel_target = client.beta.organization.claude_tag.bundles.targets.create(
    "capp_011CZkZjLP1cWxj5EtMmdgbq",
    target={
        "type": "slack_channel",
        "slack_channel_id": "slch_011CZkZmRt4vNq8sHbYw2KdX",
    },
)
```